# Annotated code: a Python router for Managed Agents webhook events

A Claude Managed Agents webhook (beta) carries an event `type` and an `id`, never the full object. The receiver fetches the object with a `GET` call, which keeps each delivery small and prevents a retried delivery from handing over stale data. The router below decides what to fetch. The `fetch_*`, `follow`, `report`, `save` and `forget` functions are your own code.

```python
def route(event_type, object_id):
    if event_type == "session.deleted":
        forget(object_id)                      # (1)
    elif event_type in ("session.status_terminated", "session.updated"):
        save(fetch_session(object_id))         # (2)
    elif event_type == "deployment_run.succeeded":
        run = fetch_deployment_run(object_id)  # (3)
        follow(run.session_id)
    elif event_type == "deployment_run.failed":
        report(fetch_deployment_run(object_id))  # (4)
```

1. A permanently deleted session can't be fetched, so the event is final. The same holds for other deletion events, including `agent.deleted` and `deployment.deleted`.
2. Archiving a session sends `session.status_terminated`, as does an unrecoverable error. A change to the session's name or configuration sends `session.updated`.
3. `deployment_run.succeeded` says that a scheduled run created its session, not that the session's work is finished. Its `data.id` is the run ID, identical to the one on that run's `deployment_run.started` event. The fetched run holds `session_id`, which is spelled `sessionId` in Java, `sessionID` in PHP and `SessionID` in C# and Go. Subscribing to session events is the other way to follow the work.
4. `deployment_run.failed` means that no session was created. It also repeats the run ID from the started event, and the fetched run contains the error details.

Manual runs emit no `deployment_run` events, so branches 3 and 4 handle scheduled runs only.